When a shift changes, a warehouse dispatch tool gathers several separate notes, such as a closed dock and a new cutoff time, and wants the agent to account for them from then on. The developer wonders whether each note needs its own request. In Claude Managed Agents, the `system.message` event, which appends system context mid-session, has a `content` field that accepts 1 to 1000 text items. Each item has the form `{"type": "text", "text": "..."}`, so the notes fit in one event. In Python:

```python
client.beta.sessions.events.send(
    session.id,
    events=[{
        "type": "system.message",
        "content": [
            {"type": "text", "text": "Dock 3 is closed."},
            {"type": "text", "text": "The shipping cutoff is now 4 p.m."},
        ],
    }],
)
```

With no notes to report, the tool should skip the event, since the minimum is one item. A supported primary model, such as Claude Opus 4.8, is required.